Lena leads a data team that gets its Claude Desktop plugins from a GitLab repository and also uses a remote connector. The company is moving from a cloud provider to Claude Enterprise, and she wants to know what she must rebuild.

Plugin marketplaces that users added over HTTPS from github.com, gitlab.com, bitbucket.org, or a GitHub Enterprise host that the organization connected to Claude migrate once the administrator turns on the skills settings. Claude must be able to access the repository. If Lena's marketplace was added over HTTPS from gitlab.com and meets that condition, it comes over, and each teammate then installs the plugins they want in **Plugins** or **Customize > Plugins**, whichever the sidebar shows.

Remote connectors, other plugin marketplaces, and plugins that users didn't upload are not migrated. Lena's team sets those up again.